A JSON schema for a Claude tool or a structured output does not have to be written by hand in Rust, because Anthropic's `anthropic` crate (public beta) can derive it from a Rust type. Tool definitions get their schema through `Tool::for_type` or `Tool::strict_for_type`, and structured outputs go through `JsonOutputFormat::for_type` or the `parse` method of `Messages`. Identical methods exist on the beta types, `BetaTool` among them. All of this is switched on by the Cargo feature `schemars`.

```sh
cargo add anthropic --features schemars
```